Picking the workspace that pays for an Apple app's Claude usage is a one-time decision under App Attest, the keyless authentication mode of the beta Claude for Foundation Models Swift package. A workspace with Anthropic Human Review switched off is unsuitable, since App Attest won't function there. The selection happens in the **Workspace** dropdown menu while creating an app integration in the Claude Console, and the integration stays tied to that single workspace.